# Worked example: a first week in Claude Code after using Cursor and Windsurf

Priya's repository has rules in `.cursor/rules/` and a `.windsurfrules` file. She wants Claude Code to know them and to learn how she works.

**Day one: generate `CLAUDE.md`.** This file holds the persistent instructions that Claude Code reads in every session. The `/init` command generates it and folds in the relevant parts of Cursor rules (`.cursor/rules/` or `.cursorrules`) and Copilot rules (`.github/copilot-instructions.md`). Windsurf rules need `CLAUDE_CODE_NEW_INIT=1`, so Priya sets it first. With the variable set, `/init` also reads `AGENTS.md`, `.devin/rules/`, `.windsurf/rules/` or `.windsurfrules`, and `.clinerules`.

**The rest of the week: auto memory.** With this feature Claude saves its own notes, with no writing on Priya's part, and labels each through a `type` field in the frontmatter. If Claude saves what she tells it, the notes sort like this:

* She is the backend lead and prefers short explanations: `user`.
* She corrects an approach to testing: `feedback`.
* The release deadline is Friday, which neither the code nor git history shows: `project`.
* Bugs are filed in the team's issue tracker: `reference`.

The rules that `/init` placed in `CLAUDE.md` aren't saved again, because auto memory skips what those files already say. Architecture, file paths, and debugging fixes are skipped too, as the codebase supplies them. Some sessions add nothing, since a note is kept only when it would help a future conversation.

**Friday: a new worktree.** Priya's notes are in `~/.claude/projects/<project>/memory/`. Because `<project>` is derived from the git repository, the new worktree uses the same directory, as does any subdirectory of the repo.